SEP-1686, the Model Context Protocol (MCP) tasks proposal created on 2025-10-20, backed its argument with use cases that Amazon had seen. One was healthcare and life sciences data analysis, with workflows taking upwards of several hours, which made retries undesirable. Another was enterprise automation platforms, whose owners wanted to dispatch processes concurrently and collect results later. Those customers were considering a webhook-backed system outside MCP and preferred built-in status checks to building notification systems themselves.